**The `tool.check` event and its timing**

`tool.check` is an event that a mod you install in Claude Code can handle in order to give its answer on a tool call Claude makes. Its place in the sequence is after the `PreToolUse` hooks, the custom shell commands that evaluate permissions before the permission prompt. By the time a mod's `tool.check` handler answers, those hooks have already run on the call.